Graceful stream closure in Zoom RTMS means that the backend itself requests shutdown by sending `STREAM_CLOSE_REQ` on the signaling socket, the WebSocket for control messages. The RTMS connection reference of the Zoom plugin, in Anthropic's knowledge-work-plugins repository, recommends it "when your app wants deterministic teardown instead of waiting for a stop webhook or socket failure." The app starts the close and does not depend on either of those outside events.